**Quick check: for Zoom WebSocket subscriptions I need both the client ID and the client secret, and they're on the same Marketplace screen, correct?**

Correct on both counts, according to the websockets skill in the partner-built Zoom plugin for Claude (GitHub repository anthropics/knowledge-work-plugins). The skill marks `ZOOM_CLIENT_ID` and `ZOOM_CLIENT_SECRET` as required. `ZOOM_CLIENT_ID` is the OAuth app identity for WebSocket subscriptions, and `ZOOM_CLIENT_SECRET` is the OAuth app secret. For both variables it gives one location: Zoom Marketplace -> OAuth app -> App Credentials. Copy the two values from there into your `.env` file under those names.